**I'm new to modeling. With the 3-statement-model skill, where does the cash number on the balance sheet actually come from?**

It comes from the bottom of the cash flow statement. The formula reference of the 3-statement-model skill (model-builder plugin, in Anthropic's anthropics/financial-services repository) adds cash from operations (CFO), cash from investing (CFI) and cash from financing (CFF) to get the Net Change in Cash. That change is added to Beginning Cash to give Ending Cash, which links to the Cash line on the balance sheet (BS).

```
Net Change in Cash = CFO + CFI + CFF
Beginning Cash
+ Net Change in Cash
= Ending Cash (LINK TO: BS Cash)
```